To collect what a Claude Managed Agents session produced, a developer asks the Files API for that session's files alone. Two values go on the SDK call: a scope that identifies the session, and the beta name `managed-agents-2026-04-01` inside `betas`. The call that accepts them is `client.beta.files.list`, shown in TypeScript-style syntax:

```ts
const outputs = await client.beta.files.list({
  scope_id,
  betas: ["managed-agents-2026-04-01"],
});
```

Its results are the files written to `/mnt/session/outputs/`. The HTTP version is a `GET` to `/v1/files?scope_id=...`.